**What a lookup reveals about a Claude API key**

Code that manages API keys can read several details about one key. Anthropic's example 200 response carries identifying fields (`id`, `name`, `type`, `key_type`, `partial_key_hint`), two timestamps (`created_at`, `expires_at`), three nested objects (`created_by`, `principal`, `scope`) and a `status`. The secret value is never included. These eleven fields come from the example for the Admin API's Retrieve API Key endpoint, called with an Admin API key at `GET /v1/organizations/api_keys/{api_key_id}`.